The hiring-screener skill in Anthropic's small-business plugin tells Claude to read past presentation and score the work itself. Its example is that "Fixed AC units at stores" and "Managed HVAC asset lifecycle across a retail portfolio" may describe the same work. When a resume does not address a criterion, Claude is to mark it with a dash and not infer an answer, because guesses let bias in, in both directions.